**Two responses per question: how a Wolfram Alpha tool call unfolds**

The Claude Cookbook recipe "Using the Wolfram Alpha LLM API as a tool with Claude", published April 3, 2024, uses the `anthropic` Python SDK and sets `MODEL_NAME = "claude-haiku-5-5"`. It gives Claude one tool, `wolfram_alpha`, which sends a query to the Wolfram Alpha LLM API and has a single required parameter, `search_query`.

In the recipe's example output, Claude needed two responses for each question shown. The stop reason, a label printed with each response, tells them apart. The initial response ended with `tool_use`: Claude had not answered yet and was asking for `wolfram_alpha` to be run. After the application supplied the tool result, the second response ended with `end_turn` and held the final text answer.

The content of the initial response consisted of two blocks in a fixed order. First came a block of type `text` containing Claude's reasoning between `<thinking>` tags. After it came a block of type `tool_use`, which was the call itself.

The reasoning settled two points before each call. One was why the tool suited the question: a square root is a mathematical calculation, and an astronomical distance is scientific data. The other was whether the user's request supplied enough to fill `search_query`.

The second block for the square root question was printed as follows:

```
ContentBlockToolUse(id='toolu_011CkyJcwahqGaL513uFhdYJ', input={'search_query': 'square root of 1764'}, name='wolfram_alpha', type='tool_use')
```

It has four fields: an `id` that begins with `toolu_`, an `input` object with the parameter values, the `name` of the requested tool, and `type='tool_use'`.